**Legacy Chat / Chat + Claude Code seats on Claude Enterprise: is usage included in the seat price?**

It isn't. For Enterprise organizations that still have the legacy Chat and Chat + Claude Code seats, the seat fees are billed annually, and usage is a separate charge at API rates. If your plan is sales-assisted, that usage is billed in arrears, meaning after it has been consumed. This is the same usage billing that applies to the current single Enterprise seat. These two seat types are closed to new contracts and exist only in organizations provisioned with them before the transition to the single seat.